A contractor on an older Claude Code install starts a background session and stares at the terminal for most of a minute before it gives up with this:

```text
background service did not become reachable within 45s
```

Nothing in it explains why, and he starts guessing. That wording belongs to Claude Code versions before v2.1.246. On those releases, when the background service (the process hosting background sessions) exited early, the failure showed up only after a 45-second wait, and the service's own error line was missing.

From v2.1.246 on, Claude Code reports the failure as `background service exited before it became reachable` together with the first error line the service printed, if it printed one. Moving to a newer version gives him the actual reason to act on.